**Two settings worry me as we leave Claude Opus 5.5 for Claude Opus 5.6: a big output limit on batch jobs, and fast mode on our live path. Do either need attention?**

Both do. Limit each batch request to Claude Opus 5.6 (`claude-opus-5-6`) to 128,000 output tokens. The limit is per request within the batch, and the step applies when migrating from Claude Opus 5.5, 5, 4.8, 4.7, 4.6, Claude Sonnet 5.5, or Claude Sonnet 5.

For the live path, check every request that asks for fast mode. That check is listed for a shorter set of starting models: Claude Opus 5.5, Claude Opus 5, and Claude Opus 4.6. Test both paths in a development environment before switching production traffic.